A secret key shipped inside a web or mobile app can be extracted by anyone, and whoever extracts it can send unauthorized requests. That risk applies to the API key that authenticates requests to Claude through the Anthropic API. For this reason, the rule for applications built on Claude is that client-side code never contacts the Anthropic API itself; a server that you control makes those calls.